**Refreshing an agent's context after many turns**

An agentic system can count turns and, past a threshold of its choosing, expose a tool that contains context or encourage Claude to use it. It can also inject the material during context compaction. For a very long conversation outside such a system, placing reminders in the user turn is the recommended move. These methods replace reminders written as prefilled assistant text, which Claude 4.6 and later models and Claude Mythos Preview refuse with a 400 error in the last assistant turn. The goal they serve is called context hydration and role consistency.